The opt-in controls beta relates to preserved thinking on Claude Fable 5.1 (`claude-fable-5-1`), the behavior in which editing earlier turns invalidates thinking blocks. Four platforms have this beta: the Claude API, Claude Platform on AWS, Bedrock and Vertex. Whether Foundry has it is unconfirmed, so a Foundry deployment should not depend on it without checking first.